`Send`, written as a one-line local function, posts any client event to a Claude Managed Agents (beta) session from C#. Its parameter type is `BetaManagedAgentsEventParams`, and it wraps the argument in the `Events` list that `events.Send` expects. The types require `using Anthropic.Models.Beta.Sessions.Events;`. A user message is one such event: a `BetaManagedAgentsUserMessageEventParams` with a `BetaManagedAgentsTextBlock` in `Content`. Open the session's stream before sending.

```csharp
using Anthropic.Models.Beta.Sessions.Events;

var events = client.Beta.Sessions.Events;
Task Send(BetaManagedAgentsEventParams e) => events.Send(session.ID, new() { Events = [e] });

await Send(new BetaManagedAgentsUserMessageEventParams
{
    Content = [new BetaManagedAgentsTextBlock { Text = "Add a unit test for the parser" }],
});
```